An ID like `global.anthropic.claude-opus-5-6` in a codebase means that the calls to Claude Opus 5.6 are written for Amazon Bedrock, which sets its own lifecycle dates for Claude models. A developer who wants Claude API model IDs such as `claude-opus-5-6`, in the dateless form wherever the Claude API has an alias, together with Anthropic's first-party model lifecycle, needs the other AWS option. That option is Claude Platform on AWS, which does not use Bedrock-style IDs.